Priyanka builds a research assistant in Java for a publishing house. She tracks token use with a counter she wrote herself, keeps her own records of the editors who use the app, and has been asked to test claude-opus-4-7. Her project depends on version 2.25.0 of the Anthropic Java SDK.

The next release is the one she needs. Version 2.26.0, published on 2026-04-16, added three things to the SDK's API support: the claude-opus-4-7 model, token budgets and user_profiles. Raising the dependency to 2.26.0 or later lets her try the model, compare token budgets with her counter, and evaluate user profiles against her own records.

User profiles were extended in later releases. Version 2.60.0 (2026-09-01) added `external_user_onboarded_at` and sorting the profile list by name with `order_by=name`.